Recruiter BFF, a free job search plugin in the Claude marketplace, tells users whether they match a role before they apply, according to its listing. The user pastes a job posting, and the plugin returns three things: a score from 1 to 5, a check of the posting's key requirements against the user's resume, and a straight answer on whether to apply or skip.